**Q: I'm building my first Claude Code plugin. Do I have to list each slash command somewhere before Claude Code will pick it up?**

No. According to the plugin-features reference in the command-development skill of the plugin-dev plugin (anthropics/claude-plugins-official), Claude Code discovers plugin commands automatically, and no manual registration is required. Each slash command is a Markdown file placed in the plugin's `commands/` directory, which sits next to the `plugin.json` manifest:

```
plugin-name/
├── commands/              # Auto-discovered commands
│   ├── foo.md
│   └── bar.md
└── plugin.json           # Plugin manifest
```

Discovery happens at plugin load time. When Claude Code loads the plugin, it finds the files in `commands/` and makes them available as slash commands.